Two cloud engineers disagree over lunch: one thinks Anthropic's models only reached Amazon's managed model service when Claude 2 arrived, and the other remembers earlier ones. The second engineer is right. Amazon Bedrock, the fully managed service that offers foundation models via an API, launched in April 2023. At that launch, Claude 1.3 and Claude Instant were among the first foundation models available to Amazon Web Services (AWS) customers. Claude 2 came to Amazon Bedrock later, with Anthropic announcing its availability on August 23, 2023. So the order runs from Claude 1.3 and Claude Instant in April 2023 to Claude 2 in August of the same year.